# Lab: one request, two strict tools

**Goal.** Use the Python SDK for the Claude API to give `claude-opus-5-6` a flight tool and a hotel tool whose parameters are both validated. Strict tool use (`"strict": True`) is set on each definition and makes inputs follow that tool's JSON Schema, which suits reliable multistep agents.

```python
import anthropic

client = anthropic.Anthropic()
response = client.messages.create(
    model="claude-opus-5-6",
    max_tokens=1024,
    messages=[{"role": "user", "content": "Help me plan a trip from New York to Paris for 2 people, departing June 1, 2026"}],
    tools=[
        {
            "name": "search_flights",
            "strict": True,
            "input_schema": {
                "type": "object",
                "properties": {
                    "origin": {"type": "string"},
                    "destination": {"type": "string"},
                    "departure_date": {"type": "string", "format": "date"},
                    "travelers": {"type": "integer", "enum": [1, 2, 3, 4, 5, 6]},
                },
                "required": ["origin", "destination", "departure_date"],
                "additionalProperties": False,
            },
        },
        {
            "name": "search_hotels",
            "strict": True,
            "input_schema": {
                "type": "object",
                "properties": {
                    "city": {"type": "string"},
                    "check_in": {"type": "string", "format": "date"},
                    "guests": {"type": "integer", "enum": [1, 2, 3, 4]},
                },
                "required": ["city", "check_in"],
                "additionalProperties": False,
            },
        },
    ],
)
print(response)
```

**Step 1: list the obligations.** A flight call must supply `origin`, `destination` and `departure_date`. A hotel call must supply `city` and `check_in`. Both `travelers` (1 to 6) and `guests` (1 to 4) are optional integers.

**Step 2: count the `tool_use` blocks.** Don't treat two as certain. On models later than Claude 5.5, `claude-opus-5-6` among them, a response can hold fewer calls than expected and report no error. That can happen when a call missed its schema or named a client tool absent from the request.

**Step 3: plan for streaming.** If you later stream this request, execute calls only after confirming two things: the stream finished with `message_stop`, and the stop reason is `tool_use`. Any other stop, or an `error` event, means that the final call might be incomplete.